`skill_display_name` is null for a member's own skill, whether private or from a personal plugin, in the Claude API's Get Skill Usage response (`GET /v1/organizations/analytics/skills`, Claude Enterprise plan, `read:analytics` scope). The endpoint does not disclose those names to analytics-key holders. One exception exists: if the skill's owner used it from Claude Code or Cowork during the requested period, the field shows the name that the client reported at the time.